Integration tests for a restaurant menu-description generator keep picking up the developer's personal Anthropic settings. Her workaround is to rename a folder in her home directory before each run and rename it back afterward.

An environment variable does the job. The Claude SDK looks for profiles, its named configuration files, in a configuration directory, and `ANTHROPIC_CONFIG_DIR` comes first when locating it:

```bash
export ANTHROPIC_CONFIG_DIR=/tmp/menu-tests/anthropic
```

With that set, a profile named `ci` loads from `/tmp/menu-tests/anthropic/configs/ci.json`, and her own folder can stay where it is. Without the variable, the SDK uses `~/.config/anthropic` on Linux and macOS, and `%APPDATA%\Anthropic` on Windows.

If the tests still use the wrong credential, she checks for `ANTHROPIC_API_KEY` or `ANTHROPIC_AUTH_TOKEN` in the shell, since those rank above profiles in the SDK's credential order.